`.userProfileId(id)` is the `MessageCreateParams` call that passes a user profile's id on a request in the Claude API Java SDK. The id comes from the user profile methods on the client, which create a profile, retrieve one by id and list profiles. User profiles are non-beta, so the matching `MessageCreateParams` is the one in `com.anthropic.models.messages`.

```java
client.userProfiles().create(...);
client.userProfiles().retrieve(id);
client.userProfiles().list();

// on MessageCreateParams
.userProfileId(id)
```